**`{"type": "tool", "name": "get_weather"}` as a `tool_choice` value**

This value forces Claude to call the tool named `get_weather`. It works in a Claude Messages API request to a model that accepts forced calls, such as Claude Haiku 5.5 (`claude-haiku-5-5`).

```json
{
  "tool_choice": { "type": "tool", "name": "get_weather" }
}
```

Claude Fable 5.2 and 5.1, Claude Mythos 5.2 and 5.1, Claude Opus 5.6 and 5.5, and Claude Sonnet 5.6 and 5.5 return a 400 error for it. It is also unavailable with manual extended thinking (`thinking: {"type": "enabled"}`).